**Q: I'm brand new to putting Zoom calls inside a React Native app. How many functions does the Meeting SDK wrapper give me, and what are they called?**

The Zoom plugin's Wrapper API Reference lists six methods for the Zoom Meeting SDK React Native package. The Zoom plugin is a partner-built Claude plugin in Anthropic's `knowledge-work-plugins` repository. These are the signatures it gives:

```ts
initSDK(config): Promise<boolean>
isInitialized(): Promise<boolean>
joinMeeting(config): Promise<number>
startMeeting(config): Promise<number>
updateMeetingSetting(config): void
cleanup(): void
```

Four of the methods accept a `config` argument: `initSDK`, `joinMeeting`, `startMeeting` and `updateMeetingSetting`. The remaining two, `isInitialized` and `cleanup`, take no arguments. Joining a meeting and starting a meeting are separate methods, and each has its own required and optional config fields.